Museum educator Lucia set up reusable design instructions in Claude a month ago. Since then she has noticed herself making the same corrections to exhibit handouts: bolder colors, more information per page, a different type style.

Those instructions are a Claude Skill, and a Skill can become more personalized over time. After applying it several times, Lucia can take the patterns she has noticed, such as bolder color choices, tighter information density or specific typography preferences, and update the skill file itself so that it embeds her evolving standards. She can add new quality gates, meaning checks that matter to her, and incorporate screenshots of work she loves as reference examples. Skills depend on code execution and file creation being on in Settings > Capabilities > Skills.